"Why does it only ask me sometimes?" The question comes from a shop manager whose online store uses several Claude agents to tidy product listings. Some tool calls pause for her approval, and others never prompt her. The developer needs to explain the pattern.

The answer is the permission policy in Claude Managed Agents, a beta that uses the `managed-agents-2026-04-01` header. A tool call needs the client's permission in two cases:

- The policy is `always_ask`.
- The policy is `auto`, and the server reaches no determination about the call.

Under `auto`, then, the prompts she sees are the calls that the server left undecided. If she wants to be asked about tool calls consistently, `always_ask` fits. In both cases a subagent's request is cross-posted to the primary thread (the session-level event stream), and the client answers with a `user.tool_confirmation` event carrying `tool_use_id`.